`claude plugin add <source>` is not a Claude Code command, and running it fails with `error: unknown command 'add'`. The replacement depends on your goal. To add a marketplace, a catalog that Claude Code installs plugins from, run:

```shell
claude plugin marketplace add <source>
```

To install a plugin, run:

```shell
claude plugin install <plugin>@<marketplace>
```